**How many profiles to create before customers link**

Count the Claude organizations that will link to your app: each one needs its own record on your side. If a customer has two teams with separate Claude organizations, that means two records, and any that already exist don't need to be created again. A new record gets a name plus the ID that you use for the customer, sent as `reference_id`. Claude Platform calls this record a user profile, and creating it is the first step of Linked billing (beta), which bills Claude API requests to the customer's organization.